If Claude Code pauses to ask permission for a test command while it is pursuing a completion condition, check the permission mode. Manual mode continues to ask before tool calls that your settings haven't already allowed, and an active goal leaves that mode as it was. Unattended goal turns need auto mode, which removes per-tool prompts, so use that mode when you run `/goal`.